At least every 6 months, Anthropic will publish fresh information about how many people in the European Union receive its online services. The wording "at least" makes 6 months the longest gap between updates. Between publications, Anthropic keeps monitoring the number. The measure covered by this commitment, which Anthropic reports under Article 24(2) of the DSA, is the average monthly active recipients of its services in the EU.